**Code Review compared with the Claude Code GitHub Action**

Code Review provides automatic review on every pull request, with no workflow file to write or maintain. It is a separate product from the Claude Code GitHub Action (`anthropics/claude-code-action`), which you configure through workflow files in your repository and which can respond to `@claude` mentions, automate tasks, and turn issues into pull requests. When automatic pull request review is the goal and a workflow file is unwanted, Code Review is the alternative.